The Close MCP server is the Model Context Protocol (MCP) interface between Claude and Close CRM. Its listing in the Claude marketplace shows eight tools whose names start with `find_`:

- `find_email_templates`
- `find_sms_templates`
- `find_lead_smart_views`
- `find_lead_statuses`
- `find_opportunities`
- `find_pipelines_and_opportunity_statuses`
- `find_scheduling_links`
- `find_workflows`

Each of these names ends in a plural noun, such as templates, statuses, links or workflows.